**content_block_location citations**

`content_block_location` is the citation type that the Claude API returns for custom content documents, the document type with developer-defined chunks. In the Claude Cookbook's example output, from a notebook that uses `claude-sonnet-5-5`, such a citation sits in the `citations` array of a response text block and has `cited_text` and `document_title` fields. The text values are shortened here:

```json
{
  "type": "text",
  "text": "You should receive an email with your tracking number once your order ships. ...",
  "citations": [
    {
      "type": "content_block_location",
      "cited_text": "Once your order ships, you'll receive an email with a tracking number. ...",
      "document_title": "Order Tracking Information"
    }
  ]
}
```